Wedding dresses come in sizes and colors, and a bridal boutique's developer is stuck on how to represent those choices to a shopping assistant built from Claude for commerce, an open-source blueprint for commerce agents. A second open question is how the assistant passes a filled cart to the boutique's checkout.

The shopping agent reaches the store's systems through a single backend interface that the developer implements, and the backend guide in the Claude for commerce repository walks through that work. It covers four topics: identity and credentials, ordered flows, checkout hand-off, and products with options. The last two match the developer's questions.

One constraint shapes the hand-off: no method on the shopping interface places an order or moves money. Checkout stages a summary that the customer confirms in the boutique's app. The repository is at github.com/anthropics/commerce-agents.